Some members of a Claude Platform organization enter workspaces one at a time, through a manual addition to each. A new hire who should work in both a chatbot workspace and an internal tools workspace has to be added twice. In each one the hire can be made Workspace User, Workspace Limited Developer, Workspace Developer or Workspace Admin. Workspace Billing can't be given this way, because it comes only with the organization `billing` role. Members handled like this are those whose organization role is user or developer.